**Q: I saw something called Zocks mentioned alongside Claude. What is it, and where do I get it?**

Zocks has a listing in the Claude marketplace, at claude.com/marketplace/plugins/zocks. The tagline there reads "Analyze client conversations, patterns, and insights." The listing carries an "Add to Claude" link, which opens in a new tab, and that link is the route it offers for adding Zocks to Claude. The clients in the tagline are those of financial advisors: Zocks connects Claude to the client data that advisors rely on, such as meeting insights and conversation intelligence.